# Decision guide: should you send a fallback credit token?

When a Claude model refuses a request and you retry on a different model, the conversation has to be written to the second model's prompt cache. Fallback credit, in beta on select models, is a token from the refusal that reprices previously read cache content at the read rate. These questions decide whether you handle the token yourself.

**Are you using Managed Agents?** Fallback credit isn't available there. It exists only on the Messages API.

**Are the requests going through batch processing?** Leave the token out of the design. Batches don't issue credit tokens on refusals, and they don't redeem tokens either.

**Do your requests turn on `resumption` (Resumable Messages)?** Such a request can't include `fallback_credit_token`. Its refusals also set `fallback_credit_token` and `fallback_has_prefill_claim` to `null`. Retry with the resumption token, which gives the same credit.

**Is standard fallback behavior enough?** Server-side fallback and client-side fallback both apply the credit for you, which suits applications that need no custom retry logic.

**Does your own code perform the retry?** This is the one case that calls for handling the token. Send the `fallback-credit-2026-07-01` beta header on the first request and on the retry, take `fallback_credit_token` from the refusal's `stop_details`, and pass it on the retry. Keep the `fallbacks` parameter off that retry, since a request can't carry both.

| Situation | Send `fallback_credit_token`? |
| --- | --- |
| Hand-written retry on the Messages API | Yes |
| Retry that sets `fallbacks` | No |
| Batch processing | No |
| `resumption` turned on | No |
| Managed Agents | No |